**Code review: returning tool results in a Go tool loop**

A developer submitted this body for a manual tool loop on the Claude Messages API, written with the Anthropic Go SDK. `resp` is the latest response, `messages` is the history, and `runTool` is their own helper that executes a call and returns a string.

```go
for _, block := range resp.Content {
    switch variant := block.AsAny().(type) {
    case anthropic.ToolUseBlock:
        messages = append(messages, anthropic.NewUserMessage(
            anthropic.NewToolResultBlock(block.ID, runTool(variant), false)))
    }
}
messages = append(messages, resp.ToParam())
```

**What is right.** The call to `anthropic.NewToolResultBlock(toolUseID, content, isError)` is correct. It produces the `tool_result` block, and `block.ID` is the proper `tool_use_id`.

**The history is in the wrong order.** The assistant response belongs in `messages` before tool calls are handled. Move the `resp.ToParam()` line, which turns the `Message` into a `MessageParam`, to the top.

**Tools run regardless of stop reason.** Execute them only on `anthropic.StopReasonToolUse`, because a different stop may have cut a call off.

**Results are split across messages.** All results from one response should be gathered in a `[]anthropic.ContentBlockParamUnion` and sent as one user message. `NewUserMessage` is variadic, so the slice can be spread into it.

**The combined version needs an emptiness check.** A `tool_use` stop with no tool call is rare but possible, and the loop should end instead of sending a user message with nothing in it.

```go
messages = append(messages, resp.ToParam())
// handle anthropic.StopReasonPauseTurn here
if resp.StopReason != anthropic.StopReasonToolUse {
    break
}
toolResults := []anthropic.ContentBlockParamUnion{}
for _, block := range resp.Content {
    switch variant := block.AsAny().(type) {
    case anthropic.ToolUseBlock:
        toolResults = append(toolResults,
            anthropic.NewToolResultBlock(block.ID, runTool(variant), false))
    }
}
if len(toolResults) == 0 {
    break
}
messages = append(messages, anthropic.NewUserMessage(toolResults...))
```